**The `slack_channel_enabled` error code**

`slack_channel_enabled` is the value of `error.details.error_code` when Claude Tag's Remove Slack Channel request, in Anthropic's beta Organization API, is refused with 400.

```
DELETE /v1/organizations/claude_tag/slack_channels/{id}
```

The refusal applies while `enabled` resolves to `true` for the channel, as a read with `include_inherited=true` (which returns the settings that apply in the channel) shows it. The fix is to set `enabled` to `false` on the channel first. The check guards against removing a channel in use by mistake.